**Q: I figured `jwks` on a federation issuer was just a URL string. What does it really look like?**

In the example response of the Claude API's Get Federation Issuer endpoint (`GET /v1/organizations/federation_issuers/{federation_issuer_id}`), `jwks` is an object and not a string. Its `type` is `"discovery"`, and it carries two more fields, `ca_cert_pem` and `discovery_base`:

```json
"jwks": {
  "type": "discovery",
  "ca_cert_pem": "ca_cert_pem",
  "discovery_base": "discovery_base"
}
```

The values shown for those two fields are placeholders. The object sits inside the `FederationIssuer` record, which represents a registered external OIDC identity provider. Retrieving it requires an OAuth access token with the `org:admin` scope rather than an Admin API key.